**Managing RBAC Group membership in the Claude API (beta)**

Among the beta organization endpoints of the Claude API is a small set devoted to the members of an RBAC Group. The set has three operations. One lists who belongs to a group, one adds a User to a group, and one removes a User from a group. All three live under the `/v1/organizations/rbac_groups` path and identify the group by its `rbac_group_id`.

Reading membership is the job of List RBAC Group Members. A request with the `GET` method to the members path of a group returns that group's members:

```
GET /v1/organizations/rbac_groups/{rbac_group_id}/members
```

The same path accepts a `POST`, and that method carries a different meaning. It is the Add RBAC Group Member endpoint, which places a User into the group:

```
POST /v1/organizations/rbac_groups/{rbac_group_id}/members
```

Adding comes with a restriction. Some groups are provisioned by an identity provider, and such groups have the source type `"scim"`. Their membership cannot be modified via the API, so the add operation is not a way to change who belongs to them.

Listing and adding therefore share one URL and are told apart by the HTTP method alone. Removal, the third operation, is the one whose path goes a step further and names an individual User.